`cancel_order` is one of three tools in the Claude Cookbook customer service agent recipe (published April 3, 2024; Python `anthropic` SDK; model set to `claude-opus-5-5`). Its input schema requires one string parameter, `order_id`:

```python
{
    "name": "cancel_order",
    "description": "Cancels an order based on the provided order ID. Returns a confirmation message if the cancellation is successful.",
    "input_schema": {
        "type": "object",
        "properties": {
            "order_id": {
                "type": "string",
                "description": "The unique identifier for the order to be cancelled.",
            }
        },
        "required": ["order_id"],
    },
}
```

In the recipe's sample run, the user message "Please cancel order O1 for me." led Claude to select this tool. Claude took the ID from the wording of the request and produced the input `{"order_id": "O1"}`.